**Our provisioning script updates several organization webhook endpoints in parallel and now and then gets a 409. The URLs are all different. What's conflicting?**

The requests are conflicting with each other. In the organization webhooks beta on the Claude API, a request returns `409` when another request changed your organization's endpoints at the same time. Parallel updates under `/v1/organizations/webhooks` fit that description.

Retry the request that failed. The only other cause of a `409` here is a request that would make two enabled organization webhook endpoints share a URL, and your distinct URLs exclude that case. A script that handles `409` should still account for both causes, since resending the same request doesn't remove a URL clash.